Choosing a person to request a code review from, finding someone to talk to about a system, and learning who has been actively working in a codebase all depend on knowing the people behind a code area. The Glean plugin for Claude has a skill that names the owners, maintainers or experts for a specific area of code, and it is called code-owners.